A front-end developer for a bike-rental company is designing a small evidence card to sit under each chatbot answer. The card needs the quoted sentence, the name of the document, and the spot where the sentence appears. The rental terms are sent to Claude as plain text.

Citations in the Claude API supply every piece. For a plain-text document, each citation has the type `char_location`. In Python, one looks like this:

```python
{
    "type": "char_location",
    "cited_text": "Rentals include a helmet. ",
    "document_index": 0,
    "document_title": "Rental terms",
    "start_char_index": 120,
    "end_char_index": 146,
}
```

`cited_text` is the quote, and `document_title` gives the card its heading. `document_index` says which document was quoted, with 0 for the first one sent. `start_char_index` is where the quote starts, and `end_char_index` is the first character after it. A PDF citation gives page numbers instead. The document block must include `"citations": {"enabled": True}`.